Can certificate renewal for an MCP tunnel run on a timer without acting every time? On Claude Platform (MCP tunnels are in research preview), a Docker Compose deployment with programmatic access can invoke the setup component's `renew-cert` command on a fixed schedule safely. A run does nothing as long as the server certificate stays valid for more than 30 further days. The option that enables this behavior is `--renew-before=720h`, added to `docker compose run --rm setup renew-cert --output=dir:/data`.